Similarweb's plugin listing in the Claude marketplace addresses four kinds of professional: marketers, analysts, investors and strategists. It tells these users that Similarweb "helps you turn competitive questions into answers instantly." The listing also says that people can ask their questions as prompts and get real-time insights without switching tools. These are the listing's own claims about the plugin.